**Background tasks on a Remote Control device**

Remote Control connects claude.ai/code or the Claude app to a Claude Code session running on your machine. When a device connects, it shows any subagents and workflows that the session already has running in the background, including those started before the device joined. The device can also stop them. Stopping a subagent or workflow from the phone or browser makes Claude Code stop that task on your machine, where it actually runs.